A junior associate must check the authorities in a memo on a software license before a partner reads it. She has an hour and needs to know which citations deserve suspicion.

The ip-clause-review skill in Anthropic's claude-for-legal ip-legal plugin makes this visible. Its pre-delivery checklist requires that source tags are applied to citations and that no `verify` tags are stripped. A source tag records where a citation came from: `[Westlaw]`, `[statute / regulator site]`, or the MCP tool name for a legal research connector, plus `[web search — verify]`, `[model knowledge — verify]`, and `[user provided]`. The skill says citations tagged `verify` carry higher fabrication risk and should be checked first, so she begins there.

The checklist also requires the work-product header on the output. That header comes from the `## Outputs` section of the practice profile, CLAUDE.md, and differs by user role.